**Q: I've written tools for `client.beta.messages.toolRunner`. Will the tool definitions in the claude-quickstarts Cloudflare Worker demo look familiar, and is there anything to watch for?**

They will. The file `src/tools.ts` in that self-hosted sandbox demo (anthropics/claude-quickstarts) holds six `betaZodTool` definitions over the demo's fake in-memory filesystem, and they have the same shape that `client.beta.messages.toolRunner` accepts. The six are `read`, `write`, `edit`, `glob`, `grep` and a stubbed `bash`. The detail to notice is in the two search tools. Both `glob` and `grep` compile a `RegExp` from text that the model wrote, so the demo caps the pattern length and the match count.